**Q: Pyright is complaining about my patch to the Anthropic Python SDK. In most projects I'd add an ignore comment and move on. That's normal here too, isn't it?**

It isn't. The CLAUDE.md in the anthropic-sdk-python repository tells contributors to "Rarely silence a checker." Its reasoning is that in this SDK a `# noqa`, `# pyright: ignore` or `# type: ignore` usually means the code is doing something wrong.

The expected first step is to fix the code or its types. Suppression is reserved for the case where the checker is the one that is wrong, and then you follow the rules that CLAUDE.md gives under Typing. Treat the pyright error as a likely problem in your patch before reaching for a comment.